Claude does not have to load a whole skill to tell whether it fits the task at hand. The metadata at the top of the skill.md file, including the name and description, is enough for that judgment. More detail sits below in the markdown body, and Claude turns to it afterward when it is needed. This arrangement, metadata as level one and body as level two, is called progressive disclosure.